**Worked Example: Migrating a Support Prompt from Opus 4.8 to Opus 5.5**

Anthropic used a customer support benchmark to test what legacy prompt habits do during a model upgrade. The test appears in the article "Reducing cost and improving performance with Claude Platform", which first carried benchmarks for Opus 5 and Sonnet 5. After Opus 5.5 launched on September 22, 2026, Anthropic re-ran several benchmarks to incorporate or highlight the new model.

**Building the prompts.** Anthropic began with a clean prompt and planted one anti-pattern at a time, which gave six legacy prompts. Each planted item belongs to a category that Anthropic warns about for frontier Claude models:

- A retired thinking setting is dated configuration. Settings written for an older generation, such as manual thinking budgets, can be rejected by Claude Platform after an upgrade.
- A pair of contradictory refund rules can be followed more literally, since frontier models are better at instruction following, and performance can degrade.
- A manual scratchpad and a mandatory six-step procedure are scaffolds that can pile onto native reasoning and consume unneeded tokens.
- "verify twice" is a verification ritual, a kind of instruction often taken literally.
- "be maximally thorough" is a booster that can produce verbosity and extra tool calls.

One category on Anthropic's list was not among the six planted items: stale few-shot examples, tuned to an older model's failure modes, which can teach long reasoning chains where none are needed.

**Running the conditions.** Each legacy prompt went through three runs. The first used Opus 4.8. The second used Opus 5.5 with nothing altered except the model ID. The third used Opus 5.5 after `/claude-api prompt-audit`, the Claude Code command that checks for these anti-patterns, had been run once on that prompt. Anthropic reported the average across the six prompts.